Rafael clones his company's private repository over SSH every day, yet his first Claude session on the build server fails to start. The error includes git's `could not read Username for` followed by the git host's URL.

The server is the runner host of a Claude Code self-hosted environment (public beta on Team and Enterprise plans); the runner is the process that executes cloud sessions there. It clones the repository's `https://` URL, and this error means it had no HTTPS credentials for that git host. Rafael has two fixes: supply HTTPS credentials, or, if the runner host already has an SSH key, rewrite git URLs so that the clone goes over SSH.

After either fix, he starts the runner again and watches the failed session instead of starting a new one. If the session has failed several times, he waits several minutes for the runner to log `Picked up session`.